**The `active` state: what the sessions do next**

`active` is the `status.type` returned when an agent is unpaused on a self-hosted Claude Managed Agents server. In that state, each of the agent's own sessions waits for a message or for the answer to an open call. One exception is a session whose workflow run ends, since that can start a turn. A coordinator, meaning an agent that uses this one as a subagent, is different: its session can run the agent's work at once.